**I inherited an app and I'm nervous about who can access what. Can the Descope plugin for Claude help me look for holes in the login and permission code?**

It includes a skill for that job, called `auth-review`. The Descope plugin's listing in the Claude marketplace describes it as a "static security review for authentication and authorization vulnerabilities." You can invoke it directly:

```
/auth-review
```

The skill is also meant to be used when you ask in plain language to audit auth, find identity breaches, review access control or hunt for IDOR flaws. A request to review access control in the inherited app therefore matches what `auth-review` is intended for.